# Worked Example: Three Employees, Three Flags in payroll-prep

The anomaly rules of payroll-prep, a skill in Anthropic's Small Business plugin, include sample flags for Marcus, Dee and Luis. Placed in one pay run, they show how the rules combine. Flags are grouped by person, not by type, and people are ordered with unknown hours first, large dollar variances next and the rest after. Each flag is asked separately and its answer recorded, since an owner skims a batched confirmation.

**Marcus comes first.**

> Marcus, Thursday 3/12: clocked in 6:40 AM, never clocked out. Hours unknown. What did he work?

A clock-in with no clock-out always fires, as does the reverse. The remaining punch checks cover zero-length shifts (usually double-taps, still asked about) and overlapping shifts (never merged). No dollar figure appears, because unknown hours mean unknown cost, and the rules rank an invented amount as worse than no flag.

**Dee follows.**

> Dee logged 14.5 OT hours. Her four-period average is 2. That is 12.5 hours above normal, about USD 560 extra. Real, or a punch problem?

Overtime is flagged above 125% of a person's trailing 4-period average, or at any amount for someone who normally has none. A related check fires when total hours exceed an existing schedule by more than 10%.

**Luis is last.**

> Luis's rate reads USD 32.00 this period, USD 29.50 last period. If that raise is real I'll use it. If not, it is USD 100 a week I would rather ask about.

Any rate change, up or down, fires with both rates and the effective date. Sibling pay setup checks cover classification changes, new people without hire records, people missing since the last run and salaried people whose hours suggest an unpaid partial week.

Every flag has four required parts: who, when, what and what it costs.